A dedicated security team has just been formed, and the product counsel who used to cover security in launch reviews asks to take that category out of his framework.

The `/product-legal:customize` skill of the claude-for-legal product-legal plugin will not delete it. Its guardrail tells Claude never to delete a section of the product counsel profile. When a user wants to "remove" a review category, Claude is to offer to mark it with this label instead:

```
[Not in scope — route elsewhere]
```

Claude is also to name the plugin or team that picks the category up. In his case the security category stays in the profile under that label, pointing to the new security team as the owner.